**Q: We bumped the Anthropic Java SDK and new spans started appearing in our traces. Nobody on my team added any instrumentation. What's going on, and how do I switch it off?**

A: Version 2.72.0 of the Anthropic Java SDK (2026-10-14) added native OpenTelemetry tracing. If your app registers a global tracer provider, the SDK creates spans with it after you upgrade, and those spans are exported along with the rest of your traces. Requests also get trace context headers from the global propagator.

There are two ways to disable it. One is to add this call on the client builder:

```java
.openTelemetry(false)
```

The other applies to a client built with `fromEnv()`, where you can set an environment variable:

```
ANTHROPIC_OPEN_TELEMETRY=false
```